People who have not yet used Claude Code can get a one-hour, hands-on introduction from Anthropic's Claude Code specialist team. The demos in that hour are live, and they run against a real service. Anthropic offers this webinar on multiple dates under the title "Claude Code: Foundations".